**Effort settings and the advisor tool**

Effort settings interact with the advisor tool (`advisor_20260301`, beta on the Claude Messages API), which lets an executor model consult a higher-intelligence advisor model mid-generation. Lower effort can make the executor call the advisor less often. Compare effort levels on your own models and your own workload, and run each level both with the advisor and without it.